The IT team at an airline catering company swaps its API keys on a schedule, and the developer of its event collector wonders whether each swap means starting the download over. It doesn't: saved cursors for the Compliance API Activity Feed survive key rotation. A cursor is the saved position in the feed, and a production catch-up loop resumes from it:

```text
cursor = stored_cursor
loop:
  page = GET /v1/compliance/activities?before_id={cursor}&limit=5000
  store(page.data)
  if page.first_id is not null:
    cursor = page.first_id
  if not page.has_more: break
persist(cursor)
```

Each pass stores `page.data` first. The cursor moves to `page.first_id` only when that field is not null, so a null never overwrites a good position. The loop ends once `has_more` is false, and only then is the cursor written to durable storage. The key in use needs the `read:compliance_activities` scope.